**Tracing remediation sessions started for security findings**

When a Claude Code remediation session is created for a vulnerability finding in Claude Code Security, the Compliance API links the session's ID (`session_id`) to the tagged ID of the finding's scan (`scan_id`). The actor's authorization route may be present in `access_via`, although events with no project relationship lack it, as do events that predate the field. `GET /v1/compliance/activities` lists these entries under the type `claude_code_security_vulnerability_fix_session_created`.